`ANTHROPIC_WORKSPACE_ID`, like the `workspace_id` request field, is conditional in Workload Identity Federation on Claude Platform. It becomes required when the federation rule is enabled for all workspaces or for more than one. For a rule with a single enabled workspace it can be left out, and the server selects that workspace. The value is a `wrkspc_...` tagged ID, and this holds for the organization's Default Workspace too: the literal `default` still works there but is deprecated.

```bash
export ANTHROPIC_WORKSPACE_ID="wrkspc_..."
```